Intuition Pump #6, "Create a Technology Platform," belongs to the scientific-problem-selection skill in Anthropic's Bio-Research plugin, where intuition pumps are systematic prompts that help scientists generate research ideas. It asks: "Instead of answering one question, could you build a platform that enables many questions?" Three examples accompany it: antibodies for intracellular targets rather than only extracellular ones, AI that predicts the perturbations needed to reach desired cell states, and universal genome delivery vehicles.